**Q: I wrote my first MCP server in Python. Do I have to build a whole chat app around it before I can tell whether it works?**

You don't. The Python SDK for MCP (Model Context Protocol) ships with a built-in inspector, the MCP Inspector, which runs in your browser. It lets you debug and test your server in real time with no full application connected. You launch it from your activated Python environment with `mcp dev mcp_server.py`, open the local URL it gives you, connect to the server and run your tools by hand. The `mcp dev` command now starts version 2 of the inspector, so have Node.js 22.19 or later installed first.